**Keeping the fixed part of a custom prompt cached (Claude Agent SDK)**

A custom system prompt often has a fixed part and a part that varies by request. To keep the fixed part cached, a TypeScript Claude Agent SDK app passes `systemPrompt` as an array of strings instead of one string, and separates the two parts with an element called `SYSTEM_PROMPT_DYNAMIC_BOUNDARY`. Python developers can't use this technique, because `system_prompt` in the Python Agent SDK has no array form. On platforms other than the Claude API and Claude Platform on AWS, and with pre-release capabilities turned off, the split depends on Claude Code v2.1.334 or newer.